One Claude Code message sends you to Anthropic support instead of to a recovery command. It concerns an organization's usage having been paused, and the step to take is to get in touch through support.claude.com. Whether it appears in the CLI, the Desktop app or a cloud session, the text to recognize is `Usage is paused for your organization`.